**Q: To find the limits for one Claude model, do I have to pull every entry and search through them? And why might a lookup give me a 404?**

No searching is needed. `GET /v1/organizations/rate_limits` on the Claude API takes an optional `model` query parameter that narrows the response to the single entry containing that model. You can pass either a full model name or an alias. With the name stored in a shell variable `MODEL`:

```bash
curl "https://api.anthropic.com/v1/organizations/rate_limits?model=$MODEL" \
    -H 'anthropic-version: 2026-10-21' \
    -H "Authorization: Bearer $ANTHROPIC_API_KEY"
```

A 404 has two possible causes: the model was not found, or it has no rate limits for your organization. Handle that status in your code instead of expecting an empty `data` array.